**Which text to implement against**

A contractor named Tomasz is adding subscriptions for upstream happenings, such as new messages and repository pushes, to a client's Model Context Protocol (MCP) server. He printed the design proposal, pinned it above his desk and planned to treat it as his checklist for every requirement.

That proposal is SEP-3415, the Events extension, created 2026-10-05. It has reached Final status, which means it is preserved as a historical record of the design as it was accepted. Any change made to the protocol after finalization does not appear in it.

Tomasz can read SEP-3415 to see what was accepted and the motivation behind it. For authoritative requirements he should check the current MCP specification and its changelog, and follow them wherever they differ from the proposal.